Last Friday's scheduled agent scan produced no session, and its owner wants evidence that the trigger was attempted at all. Session data cannot answer this, because a rejected trigger leaves no session behind. Claude Managed Agents (beta) keeps a separate record for exactly this purpose: every attempt to trigger a deployment, successful or not, is written down apart from the session lifecycle. The record is called a deployment run, and its ID starts with `drun_`.